**Q: I come from a QA background, where work has to clear a stage gate before it moves on. What plays that role when an AI agent is doing the coding?**

A: Evals do, in the view of Anthropic's AI-native SDLC playbook, which calls them "the AI-native equivalent of stage-gate QA." In practice this is a suite that runs whenever the agent's configuration changes. After a new model is swapped in or a prompt is rewritten, the suite shows whether the agent still does the work to the same standard. Running on every change is not the only option. The playbook notes that, depending on the use case, some teams may prefer to run the evals offline on a set cadence, although its own steps describe continuous evaluation in CI.